Months after setup, a finance director might want to know who supplied the burden figure behind the plant's quotes and when. The Claude for Manufacturing plugin's `onboarding` skill prepares for that question by requiring every confirmed commercial rate to carry the name of the person who gave it and the date. If the person in the interview hasn't identified themselves, Claude asks: "And who should I put down as the source for these?" It is told never to infer the name.

The rates also aren't saved on Claude's own judgment. They are written to the plant profile, marked as **confirmed** with the name and date attached, only after the user gives an explicit yes to the approval draft.